**Q: Saw `url_not_allowed` in a Claude Managed Agents tool result. Meaning?**

That is what `web_fetch` reports when the agent asks for a URL outside the tool's own domain list: a host missing from its `allowed_domains`, or one named in its `blocked_domains`. The call comes back to the agent as an error result. The `agent.tool_result` event has `is_error: true`, and its content names `url_not_allowed`.

If the agent should be able to read that URL, look at the `web_fetch` entry in the `configs` array of `agent_toolset_20260401` and adjust its list. Editing the `web_search` entry will not help, because each tool has a separate list. Expect this signal from fetches only, since `web_search` silently omits results outside its list.